Pricing basis discipline means fixing, and writing down at the start of a Claude cost-reduction search, how cost will be counted. Three choices make up the basis: which price sheet is used, whether the accounting is cache-adjusted, and whether promo or standard pricing applies. The discipline exists because a single run's reported cost can diverge severalfold from one basis to another. Cached input bills well below fresh input, so a cache-adjusted figure and a flat figure pull apart quickly when cache rates are high.